Review and approval of a trial's protocol, informed consent documents and recruitment materials has to come from an Institutional Review Board (IRB) or Ethics Committee (EC) that is registered with the Office for Human Research Protections (OHRP). Every engaged institution supplies those documents and also holds a current assurance issued by OHRP, called the Federal-Wide Assurance (FWA). Both requirements appear in the Statement of Compliance instructions of the NIH/FDA protocol template included with Anthropic's clinical-trial-protocol skill.